After an administrator installs a newer Claude Desktop version over a running app in a third-party (3P) deployment, the default delay before a self-restart is 72 hours followed by 10 minutes without input. Supplying an hour count between 1 and 72 replaces that delay and drops the wait for idleness. The delay matters only if auto-updates are blocked by `disableAutoUpdates` and the restart is on through `installedUpdateEnforcementEnabled`. The hour count goes in `installedUpdateEnforcementHours`, introduced in version 3.6556.1.